While cleaning up references in a museum audio guide's repository, a developer finds a link on a CDN host with a long string of letters and digits as its file name. A comment beside it says only "3.5 models", and she is tempted to delete it as junk.

The link is legitimate. It leads to the Claude Haiku 3.5 and Sonnet 3.5 System Card, one document that covers both Claude Haiku 3.5 and Claude Sonnet 3.5. A system card is Anthropic's detailed documentation of Claude models, and this one is a PDF file at https://www-cdn.anthropic.com/c7822cdc35ad788ec87e14b3a9d45010f1f86c38.pdf. Nothing in the address names the models, so it cannot be built from a model name. She keeps the link, writes the full title in the comment, and notes that https://platform.claude.com/docs/en/resources/overview lists it.